The `api_key` argument of `anthropic.Anthropic` passes a Claude API key directly to the client in the Anthropic Python SDK. It is intended only for cases where a specific key must be injected. For local development, the preferred choice is the argument-free `anthropic.Anthropic()`, which resolves credentials from the environment.

```python
import anthropic

client = anthropic.Anthropic(api_key="your-api-key")
```